**I'm logged in to Claude.ai and I also have `ANTHROPIC_API_KEY` exported. I thought the login would be enough for Remote Control, but it's disabled in Claude Code. Why?**

The login alone stopped being enough in Claude Code 2.1.139 (May 11, 2026). That release disabled four features whenever `ANTHROPIC_API_KEY`, `apiKeyHelper`, or `ANTHROPIC_AUTH_TOKEN` is set, even if a Claude.ai login also exists:

- Remote Control
- `/schedule`
- claude.ai MCP connectors
- notification preferences

The fix given with that release was to unset the API key. In your case that means removing `ANTHROPIC_API_KEY` from the environment. Check for the other two as well, because any one of the three triggered the same restriction.